**When every plugin endpoint seems to be missing**

An organization that has not had the Plugins API enabled sees its endpoints as though they did not exist, with the same `404` used for a missing resource. Other failures in this Claude Enterprise API have their own statuses. Sending more than 32 MB for marketplace validation, or more than 200 MB for an upload, yields `413`. A taken name, a clashing upload still under way, or a version with `content_scan` at `processing` yields `409`.